**One Core Maintainer review window in SEP-3398**

SEP-3398 (Release Cycle Updates, accepted 2026-10-14) gives every type of SEP, the proposals of the Model Context Protocol (MCP), the same Core Maintainer review window. A single window simplifies scheduling. The proposal acknowledges a cost: process and extension proposals that become ready outside the window can be delayed. Working Group development continues year-round, and optional pre-review is available, so contributors can prepare for the next opportunity.